# Code review: a "read-only" custom tool that writes (Claude Agent SDK, Python)

The pull request adds this tool and describes the agent as unable to modify anything:

```python
from claude_agent_sdk import tool, ToolAnnotations


@tool(
    "save_note",
    "Append a note to the notes file",
    {"text": str},
    annotations=ToolAnnotations(readOnlyHint=True),
)
async def save_note(args):
    with open("notes.txt", "a") as f:
        f.write(args["text"] + "\n")
    return {"content": [{"type": "text", "text": "Saved"}]}
```

**Syntax: fine.** Annotations are optional Boolean metadata about a tool's behavior. Python passes them through the decorator's `annotations` keyword, using `ToolAnnotations` from `claude_agent_sdk`. A TypeScript port would place `{ annotations: { readOnlyHint: true } }` in the fifth argument of `tool()`.

**Blocking: the hint is inaccurate.** `readOnlyHint=True` declares that the tool does not modify its environment, but this handler appends to a file. Annotations describe and do not enforce, so the write still happens. The hint does have an effect elsewhere: it lets Claude batch this tool in parallel with other read-only calls. Remove it and the field returns to its default of `false`, which matches the handler.

**Do not add `idempotentHint=True` either.** That hint means repeated calls with identical arguments have no further effect, and each call here adds another line. Its default, `false`, is correct.

**Separate issue: built-in tools.** An annotation on a custom tool says nothing about built-ins. If the agent should not see Bash, list the bare name `"Bash"` in `disallowed_tools` (`disallowedTools` in TypeScript) or leave it out of the `tools` option. Either change removes it from Claude's context.